Getting streamed Claude API responses in PHP without extra configuration depends on which HTTP client is present in the project. The Anthropic PHP SDK detects an installed client on its own, provided that the client implements PSR-18, the HTTP interface the library is built on. When the detected client is Guzzle, the SDK prepares it for streaming by itself, which is why Guzzle is the one recommended.